**Growing from stdio to a remote MCP server**

A developer who starts with a single-process stdio server for the Model Context Protocol (MCP) may later want a multi-process remote deployment without rewriting large parts of the code. Making that move possible, along with settling on one recommended way for servers to ask clients for more information (elicitation), came at a cost: tool code is less pleasant to write than with in-line `await`. The authors of SEP-2322, created on 2026-02-03, acknowledged that drawback when they adopted the Multi Round-Trip Requests model.